**Running Claude at fixed times in GitHub Actions**

Recurring work such as a daily report can run in the Claude Code GitHub Action without anyone mentioning `@claude`. It takes two additions to the workflow: a `prompt` input with the task and a `schedule` trigger with a cron expression. If the job never fires, confirm that the workflow is on the default branch, the only place GitHub runs scheduled workflows from. For a public repository, 60 days with no repository activity also causes GitHub to disable the schedule.

```yaml
on:
  schedule:
    - cron: "0 9 * * *"
# in the anthropics/claude-code-action@v1 step, under with:
#   prompt: "Generate a summary of yesterday's commits and open issues in ${{ github.repository }}"
```